Five use cases describe where the Zoom Video SDK fits into a Unity project: running interactive virtual events, placing a live instructor in a training simulator, building support walkthrough spaces, staging product demo theaters, and trying out experimental mixed-reality collaboration. This list comes from the file `partner-built/zoom-plugin/skills/video-sdk/unity/scenarios/high-level-scenarios.md` in the GitHub repository anthropics/knowledge-work-plugins. That file, headed "Unity High-Level Scenarios", is part of the video-sdk skill in the partner-built Zoom plugin for Claude.